# Choosing `strict` or `best_effort` for fallback credit redemption

When a Claude model refuses a request, the fallback credit beta (`fallback-credit-2026-07-01`) can return a token. A retry on another model redeems it to avoid paying to cache the conversation twice. Redemption has two modes, and they differ in what happens when the credit can't be applied.

**Choose `strict` when an uncredited retry should stop.** A token that fails a check produces a 400 error, and nothing is billed. If redemption itself is unavailable, the error is a 529.

**Choose `best_effort` when the answer matters more than the credit.** In both of those situations the API serves the retry and charges the normal price.

**Consider server tools before deciding.** A retry continues the response when it sends the refused `content` back as an assistant message. Some tokens require that. If the retry doesn't do it, `strict` rejects it with a 400. `best_effort` serves it, which means the server tools execute again and appear on the bill again.

**Keep 400 handling in either mode.** A continued response with a failing token is a 400 in `strict`, and also in `best_effort` on models that reject prefill. Continuing a request that can't be continued is a 400 whichever mode is set. For that reason the outcome `reason` `continuation_excluded` never comes back, and code needs no branch for it.

**Expect some uncredited responses even in `strict`.** The reasons `reprice_unavailable` and `not_enabled` show up in both modes. Each says that the request was served without a credit, and nothing in the request needs changing. The reason `expired` is also final: either the 5 minutes have run out or a single-use token can't be used, so no further retry redeems it.